**Where do I get audit and activity data for my Claude organization, and is my `sk-ant-admin` key enough?**

Audit and activity data comes from the Compliance API, which retrieves those records for your organization on Claude Platform.

Your key may not be enough. A key starting with `sk-ant-admin...` is a Console Admin API key, the credential that an admin of a Claude Console organization provisions for the Admin API. It reaches only part of the Compliance API, so don't assume that it opens every Compliance API endpoint just because it works for listing members or API keys. Before you build on it, compare the key types under "Which key do you need?" in the Compliance API setup guide.